**Q: The card I use for the Claude API expires next month, and I honestly can't remember where I entered it. Which screen do I need?**

Open the Billing page in the Claude Console, at `platform.claude.com/spending/billing`. Payment methods for the Claude API are managed there, so that is the place to deal with your expiring card. It's also the page where you buy credits, which means you can top up on the same visit; the minimum purchase is $5 USD. Standard accounts can pay with major credit cards. Enterprise customers have the additional option of arranging invoicing or another payment method.